A retired machinist came home from a local tournament with a score sheet and one nagging question: why did he lose? He has no digital game file and is unsure whether that rules out a computer review. The `chess-analysis` component of the Chess Analysis plugin for Claude is described as covering his case. Its marketplace description says to use it when someone wants a finished chess game reviewed or analyzed from any of three starting points: a PGN, a pasted list of moves, or a score sheet. It also names the questions it is meant for, including where the player went wrong, why they lost, and which moves were blunders. His score sheet is one of the listed inputs, and his question is one of the listed questions. The condition is that the game is finished.